**A Java tool class: name, fields and placement**

A tool class is any Java class from which the Anthropic Java SDK derives a Claude API tool. Its name in snake case becomes the tool name, so `GetWeather` yields `get_weather`, and its fields define the parameters. It must be top-level or a `static` nested class. The SDK deserializes tool inputs with Jackson Databind (`com.fasterxml.jackson.databind`), and that library cannot instantiate non-static inner classes.

```java
@JsonClassDescription("Get the weather in a given location")
static class GetWeather {

    @JsonPropertyDescription("The city and state, e.g. San Francisco, CA")
    public String location;
}
```